**Q: If we adopt Resumable Messages, do we give up the caching discount when a refused request moves to a second model?**

The discount stays, but it arrives through a different token. Requests that use Resumable Messages retry on another model with the resumption token, and that token gives the same credit as a fallback credit token would.

Fallback credit is the beta Messages API feature (`fallback-credit-2026-07-01`) that bills previously cached tokens at the read price on a retry after a refusal. Its own token doesn't combine with Resumable Messages: a request that turns on `resumption` can't send `fallback_credit_token`, and refusals of such requests return `null` in both `fallback_credit_token` and `fallback_has_prefill_claim`. Build the retry around the resumption token instead.